Programmatic tool calling, in which Claude's code makes a tool call, produces calls that can't be async on the Claude Messages API, even if the tool is a custom one. The application can't answer them with a running result, a `tool_result` block whose `status` is `"running"`. A second exception also touches custom tools: a call can't be async when the request no longer defines its tool. Async tools, supported on Claude Opus 4.8 and newer models, need a custom tool that the request defines and a call that Claude's code didn't make.